**Q: What do people actually build with unprocessed Zoom audio and video?**

Four common uses appear in the Raw Recording guide of the Zoom plugin, a partner-built plugin in Anthropic's knowledge-work-plugins repository. Raw recording there means capturing unprocessed audio and video frames directly from the Zoom SDK. The first use is meeting bots for transcription. The second is custom recording pipelines. The third is AI/ML processing, for which the guide names sentiment analysis and summarization as examples. The fourth is media archival solutions.